An associate on an acquisition team has been told that a stack of contracts will come back as a spreadsheet, and she wants to know beforehand how that file will be laid out. The answer is in the Excel Output Spec, a reference file at `references/excel-output.md` inside the tabular-review skill. That skill belongs to the corporate-legal plugin, titled Corporate Counsel, in Anthropic's GitHub repository anthropics/claude-for-legal.

The spec defines the Excel workbook that the skill produces, covering how to build it, which sheets it contains, what to avoid and how to neutralize formula injection. It gives its own reason for the care: "The Excel file is the deliverable most deal teams will actually open. Get it right." The full path in the repository is `corporate-legal/skills/tabular-review/references/excel-output.md`.